**When Claude Code content starts following the organization's retention settings**

An organization's data retention settings govern how Claude Code content is retained once a primary owner turns off zero data retention for Claude Code. That decision leaves an entry among the compliance activities that the Claude API lists through `GET /v1/compliance/activities`. The entry can be recognized by its `type`, `org_claude_code_zero_data_retention_disabled`, and it corresponds to the `OrgClaudeCodeZeroDataRetentionDisabled` object in the response's `data` array.